Developers writing Claude API code in Rust, PHP, C#, Ruby, Go, Java, TypeScript or Python can find an Anthropic SDK for their language on GitHub. All eight sit under the `anthropics` account and follow one naming pattern: `anthropic-sdk-` plus the language in lowercase. C# is spelled out as `csharp`, which gives `anthropics/anthropic-sdk-csharp`, and the Go repository is `anthropics/anthropic-sdk-go`.